**Why a Windows hook sees `C:/Users/...`**

Devraj wrote a hook for a Claude Code plugin. His script splits the plugin's folder path on backslashes, and on his Windows laptop it breaks because the path arrives as `C:/Users/you/...` instead of `C:\Users\you\...`.

The value comes from `${CLAUDE_PLUGIN_ROOT}`, the variable used to write paths inside a plugin. On Windows with Git Bash installed, a shell-form hook runs through Git Bash by default. For a hook that runs through Git Bash, Claude Code passes the path with forward slashes so that Bash doesn't read backslashes as escapes.

Bash builtins, MSYS tools and native Windows binaries all accept the forward-slash form. What breaks is a script that expects backslashes, like Devraj's. He can rewrite it to handle forward slashes, or switch the hook to a form that keeps native paths: exec form, or `"shell": "powershell"`.